**Value format of `CLAUDE_CODE_GOOGLE_CREDENTIAL_HOSTS`**

`CLAUDE_CODE_GOOGLE_CREDENTIAL_HOSTS` holds the organization's own hosts that Claude Desktop on 3P (18.57950.2 and later) accepts in a Google credentials file. Commas separate several hosts, and a port other than 443 is written as `host:port`. For a `universe_domain` other than `googleapis.com`, the entry is `sts.` followed by the domain. This example value has placeholder hosts:

```text
token.example.com,auth.example.com:8443
```

The variable belongs in the `env` of the device's Claude Code managed settings, and new managed settings can replace Claude Desktop's policy, including the sandbox.